**Our shared request builder always fills in `thinking.display`. Can it stay when a Claude Sonnet 5.5 call uses `between_tools`?**

It has to go. `between_tools` is the setting that runs Claude Sonnet 5.5 without up-front thinking, and with it, any `thinking` field other than `type` returns a 400 error. That includes `display` (`display_` in Ruby, `Display` in C# and Go). Make the builder send only this:

```text
thinking: {"type": "between_tools"}
```

Nothing is lost by dropping the field. Under `between_tools`, the progress-update `thinking` blocks, which carry the longer notes the model writes between tool calls, already contain their summaries. Render each block that has text and your users will see them.